**The pre-tool check that never appears in the trace**

Mei-Lin added a validation step that runs before each tool call in her Claude Agent SDK agent, using a `PreToolUse` hook. Beta tracing is already on with `CLAUDE_CODE_ENHANCED_TELEMETRY_BETA=1`. Her backend shows turns, model requests and tool calls, yet nothing for her check.

The span she is missing is `claude_code.hook`. It wraps the hooks that run for one of the logged hook events, and `PreToolUse` is one such event. This span has an extra requirement that the others lack: detailed beta tracing, which takes two variables together, `ENABLE_BETA_TRACING_DETAILED=1` and `BETA_TRACING_ENDPOINT`. Once recorded, hook spans are children of the enclosing `claude_code.interaction` span, which covers one turn.

One warning applies before she sets the pair: it also changes where her logs and traces go, so she should check their destination afterward. Tracing is in beta, and span names and attributes may change between releases.